**Q: Same system prompt, different one-off question on every request. Is top-level `cache_control` enough?**

Not by itself. A top-level `cache_control` turns on automatic prompt caching on the Claude API, and automatic caching puts its breakpoint, the marker for how much of the prompt to cache, on the last block of the request. When your requests share only a static part of the prompt, that last block is the piece that differs each time.

This case needs an explicit cache breakpoint at the end of the static content. You can place up to four breakpoints yourself. In Python, one on the system prompt looks like this:

```python
system = [{"type": "text", "text": prompt, "cache_control": {"type": "ephemeral"}}]
```

Anything that varies belongs after that point, in the newest user turn.